**Which file answers which plugin question**

Several questions about Claude Code's plugin state can be settled from the plugins root, by default `~/.claude/plugins`. To see whether a plugin was flagged as removed after its marketplace delisted it, open `flagged-plugins.json`. To see what has been installed, read `installed_plugins.json`. Fetched marketplaces appear in `known_marketplaces.json`, except those hosted on claude.ai, which go in `known_marketplaces_claudeai.json`. When a plugin declares an MCP bundle, Claude Code v2.1.324 or later puts the files it extracts from that bundle in `mcpb/`.